**Showing tool arguments as the agent writes them**

*Surely I can render a tool call building up character by character in Claude Managed Agents, the way the reply text does?*

You can't do that with event deltas. This beta feature never previews tool use, tool results, or MCP results, so no `event_delta` will carry a partial tool call or partial output from a tool. Adding other event types to the `event_deltas[]` query parameter won't help, because it accepts only `agent.message` and `agent.thinking` and returns a 400 error for anything else.

What you do get is assistant text, and only for the thread that your connection is reading. The session-level stream previews the primary thread. In a multiagent session, a subagent's text is previewed on that subagent's own thread stream.